**Is there anything for Ramp in the Claude marketplace? I do our team's expenses in Ramp and would like to work with them through Claude.**

Yes. Ramp has a listing in the Claude marketplace at claude.com/marketplace/plugins/ramp. The listing describes it in one line: "Analyze spend and handle expenses, bills and approvals in Ramp." That covers two kinds of work, analyzing spend and handling expenses, bills and approvals, so your team's expenses fall within what it describes. To add it, use the button labeled "Add to Claude" on the listing page, which opens in a new tab.